A backend team's internal code generator, written in Python, has produced a Go worker pool with help from a stronger model's plan. An engineer now wants to tighten it with one more instruction without losing that plan.

The generator uses the advisor tool (beta, Messages API): `claude-sonnet-5` is the executor doing the work, and `claude-opus-5-6` is the advisor it can consult. Continuing takes three steps. Append the whole `response.content` as the assistant message, which keeps any `advisor_tool_result` blocks intact. Append the new user message. Then call `client.beta.messages.create` again with the same tool and beta header.

```python
tools = [{"type": "advisor_20260301", "name": "advisor", "model": "claude-opus-5-6"}]

messages.append({"role": "assistant", "content": response.content})
messages.append({"role": "user", "content": "Now add a max-in-flight limit of 10."})

response = client.beta.messages.create(
    model="claude-sonnet-5",
    max_tokens=16000,
    betas=["advisor-tool-2026-03-01"],
    tools=tools,
    messages=messages,
)
```